An accountant using an in-house assistant reports that the month-end reconciliation "just hangs." Ren, who maintains the assistant's Model Context Protocol (MCP) client, finds that its polling loop recognizes only running and finished jobs, so it never notices that the server is waiting for an answer.

The MCP Tasks Extension (SEP-2663, created 2026-04-27, Final) describes what the client should do. When a `tasks/get` response or a `notifications/tasks` notification shows `status: "input_required"`, the server's outstanding requests are in `inputRequests`. The client SHOULD fulfill them by sending one or more `tasks/update` requests with corresponding `inputResponses`.

Sending the update does not end the loop. The client SHOULD keep observing the task through `tasks/get` polling or `notifications/tasks` until it reaches a terminal state. Ren adds an `input_required` branch that collects answers, sends them and resumes polling. SEP-2663 is a historical record; the current MCP specification is authoritative.